Priya runs finance operations at a consulting firm whose staff use Claude Desktop on 3P. The firm bills its work to clients, and every month she asks consultants to guess how much of their Claude usage went to each account. The guesses never add up.

Usage tags, a beta feature of Claude Desktop on 3P, replace that guessing. A tag is a label that an administrator defines and users fill in, so the organization can see what work costs. The firm's administrator defines a `client` tag, and consultants fill it in on a project and, if the administrator allows it, on a single chat or session. The firm's collector, the system that receives its exported telemetry, then gets the value together with the usage of that work. The same value can also be sent to the firm's model provider in a request header.